# Briefing: production patterns for the Zoom transcription bot on Linux

The Zoom plugin in the GitHub repository anthropics/knowledge-work-plugins (folder partner-built/zoom-plugin) has a guide for a Linux bot that joins Zoom meetings and transcribes them. Under production patterns it covers join retries and Docker deployment.

**Join retries.** The function `joinMeetingWithRetry` defaults to 5 attempts and an interval of 60000 milliseconds, or 60 seconds. It sleeps between attempts but not after the final one, and it returns false when every attempt has failed. A return value of `SDKERR_SUCCESS` from `Join` is not enough to count as joined: `waitForJoinCallback()` must also return true. The loop reads as follows with its log lines removed:

```cpp
bool joinMeetingWithRetry(int max_attempts = 5, int retry_interval_ms = 60000) {
    for (int attempt = 1; attempt <= max_attempts; attempt++) {
        SDKError err = meeting_service->Join(join_param);

        if (err == SDKERR_SUCCESS && waitForJoinCallback()) {
            return true;
        }

        if (attempt < max_attempts) {
            std::this_thread::sleep_for(std::chrono::milliseconds(retry_interval_ms));
        }
    }
    return false;
}
```

**Image contents.** The guide's Dockerfile builds on `ubuntu:22.04`. Its packages fall into four groups:

- Build tools: `build-essential` and `cmake`.
- X11/XCB libraries: `libx11-xcb1`, `libxcb-xfixes0`, `libxcb-shape0`, `libxcb-shm0`, `libxcb-randr0`, `libxcb-image0`, `libxcb-keysyms1` and `libxcb-xtest0`.
- Development packages: `libglib2.0-dev` and `libcurl4-openssl-dev`.
- Audio: `pulseaudio` and `pulseaudio-utils`.

**Audio configuration file.** For headless audio, the image also writes `~/.config/zoomus.conf`. The file holds a `[General]` section with the single setting `system.audio.type=default`.